An agency account lead is shepherding a poster through approval. She needs to set up a review step, list what the reviewer should check, leave a note on the file and read the feedback others have left. The poster is stored in Frontify, and she wonders how much of this can happen from Claude.

The Frontify plugin, listed in the Claude marketplace, lets users route assets straight through review workflows. Its listed tools include three for workflows and two for comments:

- `frontify_create_workflow_task`
- `frontify_delete_workflow_task`
- `frontify_add_workflow_checklist_item`
- `frontify_create_asset_comment`
- `frontify_get_asset_comments`

The names line up with her list. Creating a workflow task matches the review step, and adding a checklist item matches the points to check. The two comment tools match leaving her note and reading feedback. If she sets up a task by mistake, `frontify_delete_workflow_task` is the tool named for removing one.